**"Summarize from here" and "Summarize up to here" in Claude Code**

Two entries in Claude Code's rewind menu summarize part of the conversation relative to a checkpoint, the revert point that every user prompt creates. "Summarize from here" summarizes everything after the checkpoint, which is useful after a side conversation when you just want to free up some space. "Summarize up to here" summarizes everything before the checkpoint, which fits a long setup phase you want compressed while the implementation parts stay intact.